The platform administrator at a small agency keeps getting the same question: each developer's Claude Code says the team's custom `/ship` command didn't load. So far, he has been walking people through a settings change one laptop at a time.

The `CLAUDE_CODE_DISABLE_SHIP` environment variable, available in Claude Code v2.1.331 or later, turns off the built-in `/ship` and `/steward` pull request commands, and where the entry goes decides whom it covers. An individual developer can put it in their user settings file. In a project's `.claude/settings.json`, it applies to everyone who starts sessions in that project's top folder, which suits the agency:

```json
{
  "env": {
    "CLAUDE_CODE_DISABLE_SHIP": "1"
  }
}
```

Each developer then restarts Claude Code.